**Q: Which performance numbers does Adspirer Advertising Agent track?**

Five metrics appear in the Claude marketplace listing for the Adspirer Advertising Agent plugin:

- ROAS, or return on ad spend
- ACoS, or advertising cost of sales
- CPA, or cost per acquisition
- CTR, or click-through rate
- Cost per lead

The listing says the plugin tracks these for people who run advertising from Claude through Adspirer's hosted MCP (Model Context Protocol) server. Taken together, the five measure how spend relates to revenue (ROAS and ACoS), what each result costs (CPA and cost per lead), and how often an ad is clicked (CTR).